A client service associate opens the working folder after a prospect's paperwork was processed and wants to know whether the review is really finished. With the prospect-intake skill in Anthropic's Claude for Financial Advisors plugin, she can check the files. The `/compliance` review writes two files per document it reviews, an analysis and a redraft, named from that document's file. For the Prospect Summary and the What-to-Expect Memo, the two prospect-facing outputs, they are:

```
prospect-summary-compliance-analysis.md
prospect-summary-compliance-redraft.md
what-to-expect-compliance-analysis.md
what-to-expect-compliance-redraft.md
```

Until both files exist for both documents, the skill treats the review as not having happened and the intake as not done. A clean review still writes a redraft, so "nothing needed changing" does not explain a missing file. The skill tells Claude to finish the review before handing anything back.